Nothing in the plan for a bike-share maintenance tool mentions cleanup. Its developer assumed that once the agent finished its nightly repair list, the record of that conversation would vanish the way a finished script does.

That assumption does not hold for scheduled deployments in Claude Managed Agents (beta), the feature that has an agent start sessions on a cron schedule. Each run starts a session, and sessions are stateful resources: their transcripts persist until you delete them. If the developer wants old transcripts gone, deleting them is his job.

Scheduled deployments are also not eligible for zero data retention (ZDR). There is one exception, which is self-hosted Managed Agents under Legacy ZDR. Outside that case, a scheduled deployment should not be counted as covered by ZDR.